**When valid Inference hooks signatures fail after JSON parsing**

If genuine requests from Anthropic fail verification on your AI security server, the verdict service for Inference hooks (Claude Enterprise only), check what is being hashed. A common mistake is to parse the JSON, encode it again and run the HMAC on the result, which need not equal what Anthropic signed. Capture the body first, as this Python `http.server` handler line does:

```python
body = self.rfile.read(int(self.headers.get("Content-Length", 0)))
```

Feed that value to the HMAC with no parsing or re-encoding beforehand, because the signature covers the raw body bytes.